Daylight saving transitions affect scheduled deployments (cron-driven agent runs in the Claude Managed Agents beta) in two ways. On a spring-forward day, a wall-clock time that does not exist, such as 2 AM, is not triggered. On a fall-back day, a wall-clock time that occurs twice makes the deployment fire twice. Both results follow from matching the cron expression against the local clock. When neither a missed nor a duplicate execution is acceptable, pick a time outside 1–3 AM local, or schedule in UTC.